A Claude Code plugin that includes a hook or a local MCP server can be turned away by Anthropic's directory, where claude.ai and Cowork users add plugins. Those two are examples of the components that trigger a refusal. Taking them out ahead of submission is one fix. Listing the plugin in your own marketplace (a `.claude-plugin/marketplace.json` file in a git repository) is the other. The refusal applies when the submitting organization isn't Verified.